**Q: Say I've got a pile of tickets that all need a new assignee. Does Canopy's plan let me change them together, or would I be opening them one by one?**

You could change them together. The Canopy build plan, found at `prompts/canopy/BUILD_PLAN.md` in Anthropic's archived `riv2025-long-horizon-coding-agent-demo` repository, specifies bulk operations for the JIRA-like app. A user selects multiple issues with checkboxes or Cmd+click, or selects all visible issues at once.

Five fields can then be updated in bulk: assignee, priority, labels, sprint and status. Bulk delete is also specified, and it requires confirmation. The plan adds a selection count indicator and a button that clears the selection.